**A model upgrade, then a rollback, and a 400 each time**

Moving a Claude API request from a Claude 4.5 model to a Claude 4.7 or later model breaks it if the request still asks for extended thinking, which the newer models don't support. Rolling back after converting to adaptive thinking breaks it again, because models with only extended thinking (Claude 4.5 and earlier) reject that mode. Each failure is a 400 `invalid_request_error`. The setting must travel with the model:

```text
Claude 4.5 and earlier:  thinking: {"type": "enabled", "budget_tokens": N}
Claude 4.7 and later:    thinking: {"type": "adaptive"}
```